Aisha, a tooling engineer, copied the published source of Claude Code's organizational guard into a folder to experiment with it. After loading her copy, she notices that another plugin no longer gets patches when it asks for diffs.

The cause is four hooks she should have removed. The guard is the `sec-default` mod, and its first four hooks, `state.set`, `turn.step`, `tool.run` and `!ui.resolve`, serve the built-in copy: they refuse new work while a mod the organization requires has stopped running, and otherwise read as absent.

In a copy loaded from a folder, they should be deleted. Under any other name they stop nothing, and they never read as absent there. Nearly every event, each model request included, then passes through the copy, and other plugins' `$.vcs.diff` gives no patches. The module's source is `hooks/register.ts` in the `sec-default` folder of the `anthropics/claude-code` repository.